**Q: I'm adding events to my MCP server. Do I have to implement polling as a baseline before offering streaming?**

You don't. SEP-3415 (created 2026-10-05) gives the Model Context Protocol Events extension three delivery modes, poll, push and webhook, and makes none of them mandatory. Modes are advertised per event type, with each type offering any non-empty subset, so one type could be push-only while another offers poll. Poll uses `events/poll` and is plain request/response. Push uses `events/stream`, a long-lived request over which events arrive as notifications. Webhook is the third option, in which the server POSTs events to a callback URL. The extension applies to protocol revision `2026-07-28` and later.